**Design note: a webhook-triggered Python worker on Claude Platform on AWS**

*Proposal.* Run Claude Managed Agents sessions in self-hosted sandboxes, using the prebuilt worker in the Python SDK. A worker is the process on our hosts that claims queued work and runs a session's tool calls. Ours would be webhook-triggered: a handler wakes on `session.status_run_started` and begins polling the queue. The `ant` CLI does not offer that mode, so the SDK is the choice.

*Platform.* Claude Platform on AWS supports prebuilt self-hosted workers by way of the Managed Agents API, and so does the Claude API. Each lists the API as beta for all models. If we later moved between the two platforms, the feature's status would be the same on arrival.

*Required header.* Self-hosted workers need the beta header `managed-agents-2026-04-01`. We record the exact string here, date included, so that it can be checked during review.

*Session cleanup.* Managed Agents sessions hold state, and a transcript is kept until someone deletes it. A worker finishing its claimed item is not a deletion. If we want old transcripts gone, the design needs its own cleanup step with a named owner.

*Endpoints and data handling.* The Managed Agents data handling status attaches to `/v1/agents`, `/v1/sessions` and `/v1/environments`. On these endpoints the product is not eligible for HIPAA, and it is not eligible for zero data retention (ZDR) apart from self-hosted Managed Agents under Legacy ZDR. We note this as a property of the platform that readers of the design should know.